`allowUnixSockets` and `allowAllUnixSockets` control socket access in the Python Agent SDK's `SandboxNetworkConfig`. The first is a macOS-only `list[str]`, default `[]`, naming Unix socket paths that sandboxed processes can access, such as the Docker socket. The second is a `bool`, default `False`, that opens every Unix socket and, on Linux, VM sockets (`AF_VSOCK`) too. Sockets can lead to system services outside the sandbox: allowing `/var/run/docker.sock` effectively grants full host access through the Docker API and bypasses isolation. Allow only sockets that are strictly necessary.

```python
# macOS only; this entry effectively grants full host access
network = {"allowUnixSockets": ["/var/run/docker.sock"]}
```